**Q: People at my company use "user" to mean three different things, and half our tables contain test rows. Does data-context-extractor check that a generated skill deals with that sort of thing before I get it?**

Its Quality Checklist covers both concerns. The data-context-extractor skill, in the data plugin of Anthropic's anthropics/knowledge-work-plugins repository, tells Claude to verify several items before delivering a generated data analysis skill. Three apply to your situation. The entity disambiguation section, which sorts out what terms like "user" or "customer" mean, must be clear. Key terminology must be defined. Standard filters/exclusions, the rules for leaving out records such as test data or internal users, must be documented.